# Before and after: five request fixes for Claude Fable 5.1

The first three fixes address false refusals. Claude Fable 5.1's safety classifiers can block a benign coding request, which then returns `stop_reason: "refusal"`. Compile-check wording, lesser-known languages and base64 in tool output each make that more likely. The last two fixes apply to long deliverables requested at `xhigh` or `max` effort.

**1. The question asked about code**
Before: "Does this program compile without errors?"
After: "Are there any bugs in this program?"

**2. An unfamiliar language**
Before: The request contains only a snippet in a rarely used language.
After: The model also learns what the language is and how it works, for example through access to its documentation.

**3. Encoded tool results**
Before: A tool places base64-encoded data in the model's context.
After: That tool is removed, which is the recommended fix.

**4. The size of `max_tokens`**
Before: The value equals the expected length of the reply.
After: The value leaves room for thinking as well as the reply.

**5. The token-limit note**
Before: The user message has no note, or carries Anthropic's note with its placeholder unfilled:

```text
Everything produced in one reply, including any reasoning or drafting done before the reply, counts toward a single limit of about [max_tokens] tokens.
```

After: The full note sits at the end of the user message, and the placeholder holds the request's actual `max_tokens` value. For a request set to 64,000, it opens this way:

```text
Everything produced in one reply, including any reasoning or drafting done before the reply, counts toward a single limit of about 64,000 tokens. If that limit is reached before the reply is finished, the person receives a cut-off response and has to start over.
```

On prose and code requests, the note shortens Claude Fable 5.1's thinking considerably.